An engineer kept urging her brother, who manages a furniture sales team, to try the AI coding tool she uses, but he gave up each time he faced a window of typed commands. Travis Bryant, Head of US Mid-Market GTM at Anthropic, reports the same obstacle. He tried Claude Code but never got comfortable working with the terminal. What worked for him was Claude Cowork, which he says "wraps the same engine in an interface I can work in." Bryant describes that as the moment it clicked, because he finally had a way to hand off work and trust it would get done. By his account, published on claude.com, prompts in Claude Cowork read like English sentences, and he now uses it for customer briefs, weekly forecasts and scoring his 4,000 accounts.